**Authenticating a project document deletion**

To prove who is calling when permanently deleting a project document, the example request for the Claude API's Compliance API sends a compliance API key as a bearer token, together with the version value `2026-10-21`:

```bash
curl https://api.anthropic.com/v1/compliance/apps/projects/documents/$DOCUMENT_ID \
    -X DELETE \
    -H 'anthropic-version: 2026-10-21' \
    -H "Authorization: Bearer $ANTHROPIC_COMPLIANCE_API_KEY"
```

The key travels in the header named `Authorization`, and the version travels in `anthropic-version`. The endpoint being authenticated against is Delete project document, which performs a hard delete.